**What exactly is a "task" in MCP?**

*New to this. I keep seeing "task" in MCP's SEP-1686. Is it a kind of tool? What information does one carry?*

A task is not a tool. In SEP-1686 (Tasks, created 2025-10-20), a task represents the execution state of a request, such as a tool call, so the caller can start work now and fetch the result later. Its metadata has four fields:

- `taskId`: the task's unique identifier
- `keepAlive`: how many milliseconds results stay available after completion
- `pollFrequency`: the suggested milliseconds between status checks
- `status`: the current state of execution

SEP-1686 documents the experimental tasks feature that shipped in the `2025-11-25` Model Context Protocol specification. The draft specification moves tasks out of the core protocol into the `io.modelcontextprotocol/tasks` extension (SEP-2663).